To tell the team when an agent's changes have landed, a developer at a laundry pickup service is designing a chat notification. His draft fires whenever the server writes a success entry about a push, after which teammates consider the task finished.

That signal isn't reliable enough. A self-hosted Claude Managed Agents server writes a `git push ref` log line, and its `outcome` can read `ok` for a push that the Git host rejected. A notification built on the log alone could announce work that never reached the repository.

The place to confirm a push is the Git host. Before treating the agent's work as saved, he should look at the target branch there and see that the expected commits are present. His notification should follow that check of the branch.